**Q: A teammate told me that minor releases of the Zoom SDK are where the breaking changes land. Is that how Zoom's versioning works?**

No, not according to the SDK Upgrade Guide in the partner-built Zoom plugin for Claude, which lives in Anthropic's knowledge-work-plugins repository. The guide describes Zoom's version policy in three levels. Major versions may contain breaking changes. Minor versions add new features and stay backward compatible. Patch versions contain bug fixes. The major release is therefore the one that may break existing code, and the guide provides a breaking-changes checklist specifically for major upgrades. It also says to check the official Zoom changelog at https://developers.zoom.us/changelog/ before any upgrade, whatever its level.